A database designer at a car-wash franchise proposes a new column recording the format of every logged access record, in case formats differ over time. The column is unnecessary. In the Access Transparency transparency log (beta), each event becomes a leaf entry whose first byte is the leaf version, which says what set of fields the leaf commits to. One log can contain leaves of several versions. A verifier rebuilds the candidate entries for an event and accepts the event when its inclusion proof matches one of them, so nobody has to track versions per event.

The item worth tracking is the installed release of `axt-verify`, Anthropic's open-source verifier. It must rebuild the newest version the log writes. A release that cannot do so fails every event having that version with exit status `1`.